So that a Zoom App instance applies only the messages meant as state updates, the Zoom plugin's Collaborate mode examples label each message with a `type`, such as `'state-sync'`, and put the state under `data`. The receiver parses `event.payload` as JSON inside its `onMessage` listener and tests that label first. The sending half serializes the object with `JSON.stringify` and passes the resulting string as `payload` to `zoomSdk.postMessage`:

```javascript
zoomSdk.addEventListener('onMessage', (event) => {
  const message = JSON.parse(event.payload);
  if (message.type === 'state-sync') {
    applyState(message.data);
  }
});

async function broadcastState(state) {
  await zoomSdk.postMessage({
    payload: JSON.stringify({ type: 'state-sync', data: state })
  });
}
```